`request_body_too_large_after_decoding` is an HTTP 413 error code from the Claude Messages API (`POST /v1/messages`), delivered in `error.details.error_code`. It applies to compressed request bodies. The code means that the body, once decoded, exceeds the request size limit. The size that triggers this error is the decoded size, not the size of the compressed bytes that were sent.